A developer building a coding assistant lets the model doing the work consult a second model for advice. He upgrades the working model to Claude Sonnet 5.5 and leaves the second one on Claude Opus 4.8. The Claude API now answers his requests with a 400.

His setup uses the advisor tool. The model running the request is called the executor, and the tool's `model` field names the advisor. With a Claude Sonnet 5.5 executor, five advisor choices return a 400: Claude Opus 4.8, Claude Opus 4.7, Claude Opus 4.6, Claude Sonnet 5 and Sonnet 4.6. His Claude Opus 4.8 advisor is the first of those, so the advisor tool's `model` value is the field he has to change. Swapping in any of the other four produces the same error.